**My hook misses `/deploy` in VS Code**

*My `UserPromptSubmit` hook checks whether the prompt starts with `/deploy`. Fine in the terminal, but it sometimes misses in the VS Code extension. Also, shouldn't it see the skill's full text?*

In Claude Code, when you type a skill or custom command such as `/deploy staging`, the `UserPromptSubmit` hook receives that line as typed, not the expanded skill content. In the VS Code extension, the `prompt` field can include your open file's path or selected text before the command, so a check on the start of the string can miss it.

To match on a command's name or arguments, use `UserPromptExpansion`, the event that runs when a user-typed command expands into a prompt before reaching Claude.